**Q: I already have a CAD file and a few napkin sketches. I assume Claude 3D Builds only takes typed descriptions, so I'd have to start over in words?**

No, typed text is only one of four ways in. In the "Design it" step of Claude 3D Builds, Anthropic's beta feature for designing 3D models in Claude, you can begin from a description, a photo, a sketch, or a CAD file. Your existing CAD file and your sketches both qualify as starting points. Once there is a model, you have two ways to change it: ask Claude for the changes you want, or adjust the model yourself. The feature was announced in beta on Dec 21, 2026.